**Sort order of List Service Accounts**

List Service Accounts (`GET /v1/organizations/service_accounts`) in the Claude API orders its results by creation time, newest first. The service account created most recently is therefore the first entry in the `data` array on the first page, and older accounts follow on that page and on later pages reached with the `next_page` cursor. Calling the endpoint requires an OAuth access token with the `org:admin` scope, and Admin API keys are not accepted.